An IT administrator at a fulfillment company manages several organizations in Pipe17. One of them is in the middle of a system migration, and she would prefer that staff not reach it through Claude for now. She is looking for where that decision gets made.

Pipe17 is the platform behind the Pipe17 connector in the Claude marketplace, which gives Claude access to orders, inventory and fulfillments. According to the connector's listing, admins can turn off MCP access for an organization in Pipe17. MCP stands for Model Context Protocol. The control sits in Pipe17 itself and applies per organization. That matters because a user's Pipe17 sign-in reaches every organization the user belongs to, so the administrator turns off MCP access for the one being migrated.